Claude had been answering questions in a publisher's `book-covers` Slack channel for weeks. Then Ines, the art director, brought in a freelance illustrator as a Slack guest, and Claude stopped replying.

That is Claude Tag's default: Claude is disabled in any channel that includes a Slack guest. The setting that changes it is **How should Claude work in channels with guests**, and it's set per scope, meaning for the whole **Slack** page, one workspace, or one channel. It's in the **Access** group on the **Advanced** tab of each of those pages under **Claude's access > Channels**.

Ines asks an Owner to open the `book-covers` page and switch from the default, **Restrict**, to **Channel only** or **Full access**. The same setting decides whether Claude answers in Slack Connect channels, the ones shared with another company.